**Briefing: Claude artifacts as desktop apps (beta)**

On November 24, 2026, Anthropic's Claude changelog reported that a new option for Claude's Artifacts feature was rolling out in beta: a Claude artifact can be installed as a desktop app on Mac or Windows. An installed artifact gets an icon of its own and a window of its own. The changelog entry illustrated this with a Team planner artifact shown in its own app window, next to the open artifact menu.

The installation step is a single menu choice. Working in Claude Desktop, the user opens the artifact's menu and selects "Install as app".

Availability is broad but has stated exceptions. Every plan can install artifacts as apps in Claude Desktop on Mac and Windows. Two kinds of organization are left out, however: those with HIPAA-ready configurations and those with hybrid deployments can't install artifacts as apps.

A separate limit concerns data handling. Zero data retention does not cover artifacts once they are installed as apps. This differs in kind from the two exclusions above. The HIPAA-ready and hybrid rules decide whether an organization can install at all, while the zero data retention statement describes the installed apps themselves.

| Item | Detail |
|---|---|
| Status | Beta, rolling out as of November 24, 2026 |
| Surface | Claude Desktop on Mac and Windows |
| Menu command | Install as app |
| Can't install | Organizations with HIPAA-ready configurations or hybrid deployments |
| Zero data retention | Installed apps aren't covered |